The operations crew at a freight-rail scheduling company likes to run every layer of its software itself. Its lead asks for an agent platform where the endpoint that applications call, the loop that drives the agent, the stored data and the execution environments all sit on company servers. A colleague proposes self-hosted sandboxes and assumes that settles it.

It does not. In Claude Managed Agents, self-hosted sandboxes take over only the running of the agent's tool calls, while Claude still runs on Anthropic's side. The option that matches the lead's list is Self-hosted Claude Managed Agents, which puts the whole Managed Agents service on your own infrastructure. With it you host four parts: the API, the agent loop, the storage and the sandboxes. A team that wanted only its commands executed locally would pick the narrower self-hosted sandboxes.